**Summarizing a long conversation without making anyone wait**

A long Claude API session needs its older turns summarized before the context window fills, but a user should not have to sit through that step. Letting a token threshold trigger the summary puts the delay inside a live turn. Asking for the summary in its own request, and running that request off the user's path while the conversation goes on, removes the delay from every turn. The separate request is on-demand compaction, and running it this way is background compaction.